A 384-bit ECDSA host key, added while the current keys remain, is what some SSH and SFTP servers need for the Claude Desktop older-servers change in Claude for Government and Claude Desktop on third-party (3P). Two follow-up tasks go with it. Clients that pin the server's fingerprint must be updated, and where the server's `HostKeyAlgorithms` setting excludes ECDSA, the key's type (for example `ecdsa-sha2-nistp384`) has to be added there. A server needs this work when the following check answers `no matching host key type found`:

```bash
ssh -o "KexAlgorithms=-diffie-hellman-*,mlkem*,sntrup*" -o "HostKeyAlgorithms=-ssh-dss*,ssh-rsa*" -p 22 git.example.com
```